**Miro connector: comment tools**

The Miro connector, which connects Claude to Miro, has three tools with the `comment_` prefix on its claude.com marketplace listing:

```
comment_list_comments
comment_reply
comment_resolve
```

Comments also feature in one of the connector's key use cases, "Act on feedback agentically", where Claude reads and resolves comments and replies in-thread on a Miro board.